**Making one agent available for both delegation and workflows**

For a previously created agent to receive delegated tasks and also take part in workflow runs, it has to be named in two places. Claude Managed Agents (beta) never copies an entry across, and nothing is listed until you add it. Because the entry forms and rules match, the same entry works in `subagents.predefined_agents` and in `workflows.predefined_agents`:

```json
{
  "multiagent": {
    "type": "multiagent_20261001",
    "subagents": {
      "type": "enabled",
      "predefined_agents": ["agent_01J8XkN5uT3vHpLqRfWdY2"]
    },
    "workflows": {
      "type": "enabled",
      "predefined_agents": ["agent_01J8XkN5uT3vHpLqRfWdY2"]
    }
  }
}
```

This type is not available on Amazon Bedrock.